Adding a line to the end of a 30-line memory file takes the value 30, because new text lands after the line that is named. A heading above the first line takes 0. Asking for 31 goes past the range, and the application's recommended answer is:

```text
Error: Invalid `insert_line` parameter: 31. It should be within the range of lines of the file: [0, 30]
```

The number is `insert_line` and the added content is `insert_text`, two fields of the `insert` command in the Claude API memory tool, which lets Claude keep files across sessions in storage you control.